Yuki maintains a small web app for a machine learning reading group. A teammate handed her a finished Claude agent in Python, wrapped in a LangChain `AgentExecutor` named `agent_executor`, and she has to send it a member's question and show the reply on a page.

The agent follows the LangChain XML agent in the Claude Cookbook tutorial "Claude RAG agents with LangChain v1" (March 14, 2024, `langchain` 0.1.11, model `claude-opus-5-5`). It is run with the `invoke` method, which takes a dictionary:

```python
user_msg = "can you tell me about llama 2?"
out = agent_executor.invoke({"input": user_msg, "chat_history": ""})
print(out["output"])
```

The `input` key holds the user's text. The `chat_history` key gives tool usage the context of previous interactions, and this call passes it as an empty string. The answer that Yuki displays is the value at `out["output"]`.